**Two model names to update when an advisor is involved**

Moving from Claude Fable 5 to Claude Fable 5.2 takes a second edit if one model consults another through the beta advisor tool. Changing only the executor (the main model) leaves an older advisor in place, and Claude Fable 5.2 rejects the pairing with a 400 error. An executor on Claude Fable 5 could use Claude Opus 5.5 or Claude Fable 5 for advice, but the newer executor works with Claude Fable 5.2 and Claude Mythos 5.2 only. The fix is to point the advisor's `model` at `claude-fable-5-2` or `claude-mythos-5-2`.